**Q:** I'm fairly new to Go and to the Claude API. If my tool handler returns `fmt.Errorf(...)` because the user clicked "No", does the model ever hear about it, or does the error just disappear?

**A:** Claude hears about it. In the Go SDK's beta tool runner (`BetaToolRunner`, package `toolrunner`), an error returned by an approval check in the handler is sent back to Claude as a `tool_result` with `is_error: true`. A `tool_result` is the block that reports a tool call's outcome to the model. Because the check returns before the real action, that action never runs:

```go
if !approved(input.To) {
    return anthropic.BetaToolResultBlockParamContentUnion{}, fmt.Errorf("denied by the user: %s", input.To)
}
```

Here `approved` is your own function and `input` is the handler's typed argument. Keep the check above the work, and make `approved` safe for parallel calls, since one turn's handlers run concurrently.